Self-hosted sandboxes can be run with the hosted Claude Managed Agents service, and the workers behind them remain useful after a move to a self-hosted Claude Managed Agents server. The same workers, meaning the processes that poll an environment for work, can serve the new server. They don't switch over automatically: you must reconfigure them so that they point at your server.